Notes kept in a Slack canvas are out of reach when you hand a task to Claude in Slack. Thread messages are readable, attached images and PDFs within their limits are readable, and public channels can be searched by keyword, yet a canvas can't be read at all. That restriction belongs to Claude Tag, the product through which Claude works in a Slack workspace.